**Guaranteeing that design jobs make no outbound calls**

A default-deny egress policy on a Kubernetes namespace can make the absence of outbound traffic enforceable, provided the cluster's network plugin actually enforces NetworkPolicy. Without such a policy, the jobs still have no reason to reach outside: model weights were placed in the image at build time and input files are on the volume mounted at `/work`. Binder Gauntlet, the binder design guide in Anthropic's anthropics/life-sciences repository, describes this arrangement for its cluster route, where Claude Code submits each GPU step as a batch job.